A growing company is splitting its western sales team, and the systems administrator needs a second group of reps arranged like the existing small-business group, with one setting changed.

Admins can do this through Claude with the LeanData MCP, a marketplace plugin connecting Claude to LeanData Orchestration and Scheduling. In LeanData, such a group is a pool, and the plugin lets admins set up and change pools. They can create, copy, and delete pools, and they can edit settings, distribution, capping, membership rules, and pool managers.

Since a similar pool already exists, copying is the direct route. The plugin's listing shows a prompt of exactly this shape: "Copy West SMB as West Mid-Market and turn on weighting." Later adjustments to the new pool, such as its capping or who manages it, fall under the same set of admin abilities.